**Update Bundle Plugins can't reorder**

Update Bundle Plugins offers no way to rearrange plugins that a Bundle keeps. In the Claude Tag API, which is in beta and open to Claude Enterprise organizations only, the plugins you retain hold their existing positions relative to each other, whatever sequence the request uses. Your ordering matters only for added plugins, meaning those the Bundle didn't already hold. They are placed after the kept ones, in the order that you sent them.